Trustworthy answers from Claude across every workflow are a benefit claimed by a company-knowledge integration in the Claude marketplace. The listing ties that benefit to "built-in verification and lineage," which it says make such answers easy for Claude to deliver. The product that carries these two features, by Guru's own description, is the Guru MCP Server.